**Writing a fresh HTTP client for Anthropic's Plugins API. What headers does it need, and are there surprises in the response?**

The Plugins API left beta on December 14, 2026, so a new client doesn't need the `ce-plugins-2026-09-01` beta header. If you leave that header out, the request must include a valid `anthropic-version` header.

The surprise is in `content_scan.reason`, the reason field of a plugin's content scan. A response to a request without the beta header spells these values with underscores in place of hyphens, so you receive `credential_exposure` where the older spelling was `credential-exposure`. SDK and `ant` CLI releases that send the beta header get the hyphenated form, so examples copied from their output may not match what your client sees.